A fishing-charter website publishes trip recaps that Claude streams to a PHP script. The script publishes whenever its loop ends without an exception, and now and then a recap goes live with its last paragraphs missing.

A clean exit from a stream in the Claude API's PHP SDK doesn't prove that the response is complete. If the server closes the connection in mid-stream, the stream ends with no error. The script should record whether a `message_stop` event arrived and publish only if it did.

A dropped connection can also raise an exception from the HTTP client instead of the SDK. With Guzzle 7, a connection reset in mid-stream raises PHP's `\RuntimeException`. The SDK's broad `APIException` class, in `Anthropic\Core\Exceptions`, doesn't catch a dropped stream, so the script needs a separate `catch` for `\RuntimeException` alongside the `message_stop` check.